A workshop organizer is preparing one practice server for staff who sign in to Claude Desktop with a Claude account. All of them should log in as the `trainee` account, but in a trial run each laptop tried a different username.

The login name depends on the `sshHost` value of the saved connection, an entry under the `sshConfigs` key in Claude Code's managed settings. With a `user@` prefix, Claude Desktop logs in as that username:

```json
{
  "sshConfigs": [
    {
      "id": "shared-dev-vm",
      "name": "Shared Dev VM",
      "sshHost": "trainee@dev.example.com"
    }
  ]
}
```

Without the prefix, Desktop uses the host's `User` value in each person's `~/.ssh/config`. If no such value exists, it uses their local username. Leaving the prefix off suits a server where everyone has a personal account.